The Files API has stable status on the Claude API, Claude Platform on AWS, Claude Models on Google Cloud (Anthropic managed) and Microsoft Foundry (hosted on Anthropic). It lets developers upload a file once and reference it by `file_id`. The feature is not eligible for zero data retention (ZDR), since a file is retained until it is explicitly deleted or until it reaches its configured expiration.